**Continue, run tools, or return: a subagent's three paths**

Each response that a subagent receives in Anthropic's orchestration-mode example (Claude API, Python SDK) leads down one of three paths. A paused turn means sending a further request with the assistant content already in the history. A tool request means executing the tools. Anything else finishes the subagent, which hands back its concatenated text, flagged when the output was cut off by the token cap. These cases correspond to `pause_turn`, `tool_use` and all remaining values, including `max_tokens`, of the response field `stop_reason`.

```python
if response.stop_reason == "max_tokens":
    text += "\n\n(warning: subagent response was truncated at max_tokens)"
```